The `/corporate-legal:customize` skill in Anthropic's corporate-legal plugin (repository anthropics/claude-for-legal) has Claude display a "customizable map" of the user's practice profile. The map lists the profile's contents in groups, with a one-line summary of the current value. There are ten groups: Company / who you are, Active modules, Risk posture, People, M&A module, Board & Secretary module, Public Company module, Entity Management module, Workflow, and Integrations.